**Per-customer attribution works for our Messages API calls. Does it extend to agent sessions running on Claude Managed Agents?**

It doesn't. Claude Managed Agents sessions ignore the user profile ID header, `anthropic-user-profile-id`, which on the Messages API carries an end customer's `uprof_` ID. Usage from those sessions therefore isn't attributed to any end customer, whether or not your code sends the header.

User profiles exist so that Anthropic can tell each end customer's traffic apart and apply a restriction or ban to one profile instead of your whole organization. If you use Claude Managed Agents to serve end customers, contact your Anthropic account team about that traffic.